Testing a new model on the day of its release is something Thomson Reuters' engineering teams can do, and CTO Joel Hron considers the capability essential to how the company develops its products. He credits Amazon Bedrock for it. Anthropic's case study describes Bedrock as the means by which Thomson Reuters quickly tries out and deploys new Claude models without giving up strict security standards.